**We'd like to give Claude Tag our own bot name in Slack and force sessions to end after a set time. Which settings do that?**

Neither setting exists. Renaming the app and session-length enforcement are both among the controls that aren't available for Claude Tag, which is Claude working in your team's Slack channels.

Two other requests fall in the same category. Third-party deployment isn't available, and Claude Tag requires a Team or Enterprise plan. Per-user spend caps aren't available either, since the limits you set are per organization and per channel. These four aren't the whole set, so check the full list of unavailable controls in the Claude Tag documentation before planning around a setting you haven't seen.